`user_profile_ids[]` is an optional filter on the Claude API's List Workspaces endpoint (`GET /v1/organizations/workspaces`). It takes an array of user profile IDs, which have the form `uprof_...`, and returns only the Workspaces that have one of those profiles attached. No more than 10 IDs may be given. The backward cursor `before_id` isn't accepted with this filter, so further pages are fetched forward using `after_id`.